**Q: What does `allowManagedPermissionRulesOnly` change for people day to day, in Claude Code and in Cowork?**

In Claude Code, the setting hides the always-allow choices in permission prompts. It also ignores the allow, ask and deny rules that developers keep in their own settings files, so permission rules come from managed settings.

Cowork has a consequence to plan for. In a Cowork (local mode) task that asks before edits, Claude can't write to connected folders until the administrator adds allow rules for those folders. The HIPAA settings example in the anthropics/claude-code repository sets this key and counts these effects among the costs to developers.